# Lecture notes: the four thinking display values in streamed Claude responses

Streaming a Messages API response with thinking produces `thinking_delta` events, whose `thinking` field holds text for a thinking block. The thinking display setting determines which text that is. It has four values, two of them in beta.

**`"omitted"`** sends no text. It is the default on Claude 4.7 and later models and on Claude Mythos Preview. An application on `claude-opus-4-7` or `claude-opus-5-6` that leaves the setting alone therefore has no thinking text to display, and it must pick another value to get some.

**`"summarized"`** sends a summary of Claude's reasoning. When it shows up depends on the model: it streams during the thinking or arrives once the reasoning has ended. An interface that serves several models should allow for both patterns.

**`"updates"`** (beta) is limited to the progress updates that some models write between tool calls. The reasoning itself is not included.

**`"titles"`** (beta) sends short thinking titles that say what Claude is working on. Each delta contains at most one title.

Consider three products. A tutoring app that wants learners to follow how Claude approached a problem needs `"summarized"`. A coding agent with a one-line status bar fits `"titles"`, provided a beta feature is acceptable. A chat widget that renders only final answers can use `"omitted"`.

Whatever the value, a reader should skip over empty strings without treating them as errors. With `"omitted"` or `"updates"`, a block that holds reasoning still sends at least one empty `thinking_delta`, and a block that has text can open with empty ones.